Who manages the offering, Google or Anthropic, makes no difference to whether tool input can stream unbuffered from Claude Models on Google Cloud. In either case a Messages API request with streaming enabled can set `eager_input_streaming` to `true` on a user-defined tool, using any model. The resulting early delivery of parameter fragments is fine-grained tool streaming.